An engineering manager, Fatima, has been pasting screenshots of an annotated pull request walkthrough into chat so that three reviewers can follow it. Next week the whole company needs to see a similar page about a migration.

Claude Code published the walkthrough as an artifact, a live, interactive web page on claude.ai. On Team and Enterprise plans, Fatima can share an artifact within her organization in place of screenshots. She opens it in the browser, uses the **Share** control in the page header, and grants access either to specific people, such as the three reviewers, or to everyone in the organization, which suits the migration page.

Viewers have to sign in to claude.ai as members of her organization to see the page. A contractor who isn't a member can't view it through this kind of sharing.